While drawing a diagram for teammates, a network administrator gets stuck on one box. The program that manages the agent sandboxes runs in a container on a Mac, and he cannot tell which network it listens on or how its clients prove who they are.

In the Docker setup of Anthropic's openshell-policy quickstart, part of the claude-quickstarts repository, that program is the NVIDIA OpenShell gateway. It runs as a container on Docker Desktop's host network. On a Mac that means the network of Docker Desktop's Linux VM, not the Mac's own. The placement matters because OpenShell gives each sandbox a supervisor, and the supervisors dial the gateway on that VM network.

Connections to the gateway require mTLS, meaning clients present a certificate as well as the server. His diagram should put the gateway inside the Linux VM, with the per-sandbox supervisors connecting to it over mTLS.